Claude Code spend limits and workspace-level API spend limits are logged under separate activity types in Anthropic's Compliance API (`GET /v1/compliance/activities`). For an API limit on a workspace, the types are `workspace_spend_limit_created`, `workspace_spend_limit_updated` and `workspace_spend_limit_deleted`. For Claude Code, the names include `member`: `workspace_member_spend_limit_created`, `workspace_member_spend_limit_updated` and `workspace_member_spend_limit_deleted`. The Claude Code create and delete types cover per-member and workspace-default limits, whereas the update type is for per-member amounts.